GA4 Skills by Automations.app appears on the Claude marketplace in two categories, Data and Websites. Its developer tier is Verified, a label given to plugins that come from developers whose identity Anthropic has verified. The plugin, made by Automations.app, offers read-only skills for Google Analytics 4 (GA4).